**Q: All our runners trust the new CA now. How do I install the files on the VM for the Claude Code self-hosted Agent Proxy, and how do I undo it if things break?**

As root, copy that certificate authority's new files into `/etc/agent-proxy` with `cp -a --backup=simple --suffix=-old`. This keeps each old file with `-old` added to its name. Run the copy once only, because a second run overwrites those backups.

Then restart the proxy and repeat the checks you ran when you first started it:

```bash
sudo systemctl restart agent-proxy
```

To go back, rename each `-old` file over the new one and restart the proxy again. When you finish, delete the folder that the CA script wrote to, since it still contains private keys.